**How per-user AWS credentials get their Bedrock access**

With in-app AWS sign-in or a named profile, each user of Claude Desktop on 3P receives AWS credentials of their own from IAM Identity Center. The bearer-token and identity provider sign-in approaches work differently and can leave this creation step out. For the first two, the administrator creates an object that allows Amazon Bedrock inference, assigns it to the account hosting Bedrock, and adds the permitted users or groups. That object is an IAM Identity Center permission set.